**Q: Why is `auto_raise` null on the `anthropic_effective_spend_limits` rows I'm looking at?**

Null is the expected value unless two conditions both hold. In this Anthropic Terraform provider data source, `items.auto_raise` is the `auto_raise` of the limit that the row's `spend_limit_id` identifies. It has a value only when the row's `source` is the member's own per-user limit (type `user`) and that limit has an automatic raise. A row whose `source` is any other type, such as `organization` or `rbac_group`, shows `null`. So does a per-user limit that has no automatic raise.